For months, a florist marketplace has put off switching its Claude-written greeting-card messages to a newer model, because nobody could say whether the tone would survive. The developer's only plan was to change the model name on a quiet evening and watch for complaints.

She took the safer first step and ran `/claude-api build-eval`, which gave her an eval: reviewed example orders, a script that runs the app on each one, a grader and a baseline score. The app still runs on its current model. When an eval was built for a move to a newer model that has not yet been made, the next workflow is:

```
/claude-api migrate
```

Before leaving the eval workflow, she is asked whether to commit the eval. The recommended choice stores the runner, inputs, grader and `.claude/hillclimb/<flow>/` minus `traces/`, so the eval can be rerun on the next model.